**One company can self-install, another cannot**

A managed service technician supports two clients. At the first, staff add Claude to Outlook on their own without trouble. At the second, people select "Get it now" on the listing and the install never completes, even when signed in with the same Microsoft account they use in Outlook.

People who install Claude for Outlook, the add-in that brings Claude into Outlook, for themselves need the My Marketplace Apps user role in Exchange Online. Microsoft enables that role for everyone by default, so the technician should check whether the second organization removed it.

The setting that lets users access the Office Store, now called Microsoft Marketplace, is not the place to look, because Microsoft states that it does not apply to Outlook add-ins. An admin can alternatively deploy the add-in through Integrated apps in the Microsoft 365 Admin Center.